**Q: Python snippet, please: a `tools` list with web search, a bash function of mine, and Claude Opus 5.6 as advisor.**

Here are all three for the Claude Messages API:

```python
tools = [
    {
        "type": "web_search_20250305",
        "name": "web_search",
        "max_uses": 5,
    },
    {
        "type": "advisor_20260301",
        "name": "advisor",
        "model": "claude-opus-5-6",
    },
    {
        "name": "run_bash",
        "description": "Run a bash command",
        "input_schema": {
            "type": "object",
            "properties": {"command": {"type": "string"}},
        },
    },
]
```

The first entry is the server-side web search tool with `max_uses` set to 5. The second is the advisor tool, which lets the executor (the faster model doing the work) consult `claude-opus-5-6` mid-generation for guidance. The third, `run_bash`, is your client-side tool, described by its `input_schema`. The advisor tool is in beta, and its beta header is `advisor-tool-2026-03-01`.